**Giving each caller its own identity on a self-hosted Claude Managed Agents server**

When every teammate and service uses the same credential, a self-hosted Claude Managed Agents server is in its default state, where it accepts a single shared key called the server API key. To have callers authenticate individually, let them bring tokens issued by your OpenID Connect (OIDC) identity provider. Each caller's role then comes from the token's groups, while the shared key remains valid with administrator rights. This feature is single sign-on.